A legal team's negotiation playbook, risk tolerances and standard terms have to be written down somewhere Claude can find them. Claude Code users put the file in their project's `.claude/` directory. Cowork users save it in any folder they have shared through the folder picker, where it is located automatically. In both products, Anthropic's Legal Productivity Plugin expects this local settings file to be named `legal.local.md`.